**Q: Beginner question: I template today's date and the user's name into Claude's system prompt. Where else would they go?**

Later, in `messages`. The top-level `system` prompt renders ahead of the conversation, and Claude API prompt caching is a prefix match. Values like the date, a mode or a user name there invalidate everything downstream when they change, so keep `system` frozen.

Send dynamic context as a system message on models that support mid-conversation system messages (Claude Opus 5.6 does, Claude Sonnet 5 doesn't), or otherwise as text in a user message:

```json
"messages": [
  {"role": "user", "content": "Summarize my notes."},
  {"role": "system", "content": "User name: Sam."}
]
```

A message added at turn 5 invalidates nothing that precedes turn 5.